The Claude Cowork plugin marketplace is where users browse the available plugins, which are installable packages of skills, subagents, and connectors built around a specific job. Browsing is one of two ways to find a plugin. The other is to wait for Claude to suggest one, which it may do when it notices that a request would benefit from it.